While debugging a quest generator for an indie role-playing game, a TypeScript developer wants to be sure that the Claude API receives exactly the JSON schema she wrote. She uses structured outputs, which hold Claude's response to a schema, and wraps hers with `jsonSchemaOutputFormat()`. That helper does not send it untouched by default: it transforms the schema just as the Zod helper `zodOutputFormat()` does. A second argument of `{ transform: false }` sends the schema unchanged.

```typescript
import { jsonSchemaOutputFormat } from "@anthropic-ai/sdk/helpers/json-schema";

const format = jsonSchemaOutputFormat(
  {
    type: "object",
    properties: { title: { type: "string" }, repeatable: { type: "boolean" } },
    required: ["title", "repeatable"],
    additionalProperties: false
  } as const,
  { transform: false }
);
```

She passes `format` as `output_config.format` in `client.messages.parse()`. The schema has to meet the API's rules as written: `additionalProperties` set to `false` on every object, and no unsupported features, which return a 400 error.